**Getting asked before the plan is settled**

Hiro, a freelance web developer on the Pro plan, used to end every prompt with "check with me if anything is unclear." He wanted open decisions raised while the work was still being planned.

Claude Code 2.0.21 (October 18, 2025) built this in. It added an interactive question tool, through which Claude puts questions to the user, and the release made Claude ask questions more often in plan mode, the mode for planning work before execution. For Hiro, that made plan mode the place to start an ambiguous job.

Two other additions arrived in 2.0.21. Haiku 4.5 became a model option for Pro users such as Hiro. Claude Code also began supporting the `structuredContent` field in MCP tool responses, which matters to anyone whose MCP server returns that field.